**My data export can't finish in 4 minutes, and Claude's script asked for it**

*Honestly stuck. The call came through programmatic tool calling on the Claude Messages API, so it can't be async. Do I just let it lapse?*

Answer it in time instead. Claude's code waits about 4 minutes, so send a final result within that window saying the work continues. Claude then gets the output from a later tool call. A late result, meaning the follow-up `tool_result` for a different call that you earlier marked `"running"`, can share the message:

```json
{
  "role": "user",
  "content": [
    { "type": "tool_result", "tool_use_id": "toolu_07", "content": "Export 31 is still in progress" },
    { "type": "tool_result", "tool_use_id": "toolu_02", "content": "Lint finished: 0 errors" }
  ]
}
```

Here `toolu_07` is the code's call and `toolu_02` is the earlier async call.